**Lecture notes: four supervision questions for Claude agents**

An agent that works for a long time raises four questions for the prompt author. Anthropic's model-specific prompting guides treat each one as a place where particular Claude models differ, so the reading depends on the model.

**Does it keep going?** Finishing long tasks is a topic for Claude Fable 5.2 and Claude Fable 5.1, and for Claude Mythos 5.2 and Claude Mythos 5.1, which share those guides. Claude Sonnet 5.6 and Claude Opus 5.6 have research and long agent tasks. Claude Haiku 5.5 has early stopping in long agent prompts.

**Does it hand work off?** A subagent is a helper agent that receives part of the job. Three guides address subagents: the Fable 5.2 guide (also Mythos 5.2) under subagent delegation, and the Claude Opus 5 and Claude Opus 4.8 guides under subagent control.

**Does it stay within the task?** The label changes by model. Sonnet 5.6 has unrequested changes, Claude Sonnet 5.5 has initiative and scope, and Opus 5 has task scope and over-verification. Fable 5.2 and Mythos 5.2 have approvals, code ownership and caution that builds up.

**Does it tell the user what is happening?** User-facing progress updates are listed for Fable 5.2 and Mythos 5.2, Fable 5.1 and Mythos 5.1, Sonnet 5.5, Claude Opus 5.5 and Opus 5. Related entries use other wording: progress updates for Opus 5.6, progress updates and reports for Sonnet 5.6, and long-run progress claims for Claude Fable 5.

Of these guides, "Prompting Claude Fable 5.2" lists a topic under all four questions. "Prompting Claude Opus 5" lists topics for subagents, scope and progress updates.